`sshHostAllowlist` restricts SSH sessions in Claude Desktop, which run Claude Code on a remote machine, to approved hosts. A host is allowed when its resolved hostname matches one of the patterns in the list. The key is read from managed settings only. Organizations that use server-managed settings set the same list in both places: there and in the managed settings on the computer.